Check your Argo CD version before deciding how to hold it to the Claude Enterprise MCP tunnel chart that you verified. Releases older than 3.1 can name only a version through a `chart` field, so the pin comes from an exact version in a registry of your own with immutable tags, holding a copy of the verified chart. From 3.1 on, no copy is called for, because the digest goes in `targetRevision`:

```yaml
source:
  repoURL: oci://us-docker.pkg.dev/anthropic-public-registry/charts/tunnel
  path: .
  targetRevision: <chart-digest>
```